**How PwC built a self-pacing Claude Code training**

These steps describe the design PwC used for an hour-long Claude Code training of 400 people, as partner Ussama Baggili explained it to Anthropic.

1. **Pick the environment.** PwC had first intended to train on the Claude chat version. It chose instead the Claude Code CLI (command-line interface) inside the VS Code editor, so that trainees would build muscle memory for more technical usage and could then choose the product they preferred for regular work.

2. **Put the coach inside the tool.** To pace 400 people through an hour, PwC built a coach plugin for Claude Code that helps trainees move forward as they type their prompts. The plugin tells them what the training will cover and sets its structure.

3. **Wire the coach into the project.** The plugin is wired into a project distribution that contains a `CLAUDE.md` file, and that file points to a coaching workflow for Claude. The coach is triggered on session start, and the user sees it on first interaction.

4. **Teach one working habit.** The coach trains people to hold the outcome in mind first and work backwards from it, then walks them through the steps up to their first prompt.

5. **Use familiar work as the exercises.** The training simulates a day in the life of three tasks that PwC performs often. Trainees respond to proposals, produce functional and technical specs for what will be built, and build applications or mobile applications.